To find the IDs of claude.ai projects that were active during a given period, for use with the project tag endpoints (beta), a developer can read `project_id` from the Claude Enterprise Analytics API. That API must be turned on, and the `read:analytics` scope is needed. Classic projects appear if they had chat activity, and they come from Get Chat Project Usage. Active projects in the new projects experience come from this request:

```
GET /v1/organizations/analytics/projects
```